An energy utility's reporting tool answers questions about load charts packed with overlapping lines and tiny axis labels. The developer sends each chart to Claude Fable 5.1 once and asks for an answer in a single pass, and the replies miss fine detail such as which line peaks first.

On complex visual inputs like dense charts, Claude Fable 5.1 does its best work when it can iterate: analyze the image, crop to a region, and visually verify what it sees. The developer has two ways to allow that. The full benefit comes from running the model as an agent with access to a container that holds the raw images and has basic image-processing libraries such as PIL and OpenCV. If a container is too much overhead, an image-cropping tool alone also helps.